Halfway through wiring up monitoring for a solar installer's quote-writing tool, a developer gets stuck. His query for records of Anthropic employees viewing the tool's Claude API prompts comes back empty. He can't tell whether nobody looked or the recording was never set up.

The feature he is querying is Access Transparency, which writes an `anthropic_access` event to the Compliance API Activity Feed for each human view of covered content. To learn whether the organization has it enabled, he should contact the company's Anthropic account representative. If it is not enabled, the same representative handles the request for it.

Access Transparency is available to eligible customers, and eligibility can be checked in the contract terms or with the representative. Reliable coverage starts at the enablement date, with a possible delay of up to 2 hours before content is covered.